A Core Maintainer of the Model Context Protocol (MCP) has a proposal that touches several Working Groups and belongs to none. She has started asking each group for a formal sign-off and the effort is dragging.

Core Maintainer group sponsorship, defined in SEP-3398 (the MCP release cycle proposal accepted 2026-10-14), is the second of two ways to sponsor a SEP, and it requires no separate Working Group approval. The Core Maintainers agree to sponsor the proposal and designate one Core Maintainer to represent the group.

That representative has three jobs: record the sponsorship decision, consult the relevant Working Groups, and submit the ready SEP to the SEP review queue at https://voting.modelcontextprotocol.io/p/seps, the same queue that Working Group leads use. She can drop the sign-offs, but consultation with the relevant groups still has to happen.